If a Ruby agent denies Claude's tool calls again and again, `max_iterations` will not end the loop on account of those denials. In the beta tool runner of Anthropic's Ruby SDK, taken-over turns are left out of that count, so a separate counter in your code has to limit them. A taken-over turn is one where you stop the tool function by supplying the assistant message and a `tool_result` per call yourself. That is done within `each_message`, using `runner.feed_messages`:

```ruby
runner.feed_messages({ role: "assistant", content: message.content }, { role: "user", content: tool_results })
```